**Skill and plugin security scanning: three outcomes**

**Skill and plugin security scanning** in a Claude Enterprise organization checks third-party skills and plugins that users upload or edit, and users see one of three results:

- An item that passes the scan installs normally.
- An item that may carry risk remains usable, behind a caution banner that the user acknowledges.
- An item with malicious content is blocked and can't be used.